**Prettier after every Claude Code edit. How?**

Use a `PostToolUse` hook, which runs after a tool call, in `.claude/settings.json`:

```json
{
  "hooks": {
    "PostToolUse": [
      {
        "matcher": "Edit|Write",
        "hooks": [
          { "type": "command", "command": "f=$(jq -r '.tool_input.file_path') && npx prettier --write --ignore-unknown \"$f\"" }
        ]
      }
    ]
  }
}
```

Claude Code runs this command following each `Edit` or `Write` call. To verify it, have Claude use the `Edit` tool to insert a badly indented line into a file Prettier formats; the saved file should have corrected indentation.

There's one gap to know about. Only the tools named in `matcher` trigger the hook, so a file that Claude changes through the `Bash` tool doesn't get formatted by it.